A museum's audio-guide team drafts exhibit descriptions with the Claude API. The developer used to adjust `temperature` and `top_p` per gallery to get different writing styles. These now produce 400 errors on API version `2026-10-21`, and he goes looking for a renamed setting to swap in.

Anthropic's recommended replacement for `temperature`, `top_p` and `top_k` is not another parameter. The guidance is to omit them from the request and use prompting, meaning written instructions to the model, to guide its behavior.

He therefore deletes the parameters and states each gallery's style in words:

```text
Describe this exhibit in three playful sentences for children.
```

Leaving them out also avoids the 400 error on earlier API versions, where Claude 4.7 and later models and Claude Mythos Preview reject non-default values for these three parameters.